A `callout`, in the `k12-lesson-differentiation` skill from the anthropics/k12-teacher-skills repository, is something the teacher has to find at a glance in the middle of a lesson. In a Claude Doc it therefore stands apart from the script around it. Claude gives it a block of its own, either a quote block or a one-cell table, with its label in bold on the first line.